Before deciding on a new outside-tool hookup, a department head at a shipping company asks who wanted it in the first place. The administrator has been searching old emails for names and would rather have her Rust admin tool answer.

The Anthropic Rust SDK lists the requesters of a connector request through a nested beta resource, `client.beta().organization().connector_requests().requesters()`. Its method `list(RequesterListParams)` sends `GET /v1/organizations/connector_requests/{directory_connector_id}/requesters`. The path identifies the request by `directory_connector_id`, the same identifier that the other calls on a single connector request use. Awaiting the call returns `Page<BetaConnectorRequestRequester>`, a page of requester items for that one request.

```rust
// params: RequesterListParams
// returns Page<BetaConnectorRequestRequester>
client.beta().organization().connector_requests().requesters().list(params).await
```